# Runbook: a Go service that trims Claude conversations

**Service.** A Go backend calls Claude Fable 5.1 through the Claude API with adaptive thinking. It uses compaction (beta) for most conversations, and a legacy path still writes its own summaries and keeps the turns after them. Claude Fable 5.1 runs the prefix check, which validates returned thinking blocks against the conversation that produced them.

**Field names.** The Go SDK uses PascalCase, as C# does. Java and PHP use camelCase.

| Python | Go, C# | Java, PHP |
| --- | --- | --- |
| `block_binding` | `BlockBinding` | `blockBinding` |
| `prefix_mismatch_behavior` | `PrefixMismatchBehavior` | `prefixMismatchBehavior` |
| `input_transformations` | `InputTransformations` | `inputTransformations` |

**Configuration by environment.**

- Test builds set `PrefixMismatchBehavior` to `"error"`, so a block that fails the check turns the request into a 400.
- Production sets it to `"drop_block"`, so the block is discarded and the request goes through.
- Both send the `thinking-binding-controls-2026-08-01` beta header, which the setting requires, together with `compact-2026-09-04` when compacting.

**Legacy path.** Thinking in turns kept after the service's own summary, or after a cut, fails the check. Sending `"drop_block"` once doesn't settle the matter: every request that still includes those turns must carry it. Claude Fable 5.1 reads them without that thinking, and output tokens can increase.

**When drops show up.** Dropped blocks are listed in `InputTransformations` with `reason: "prefix_binding_mismatch"`. On the legacy path these entries are expected. On the compaction path, an entry whose `path` falls in a turn kept after the compaction block means a condition wasn't met. Check whether every compaction ran on a model with preserved thinking, whether kept messages were resent unchanged directly after the block, and whether `system` or `tools` changed.